# Carrying your data names into a new Docker Compose stack of self-hosted Claude Managed Agents

A stack upgraded to 0.20.0 has to locate the database and volumes that the old stack used. The `keep-names.sh` script in the new archive handles this by recording their names in `.env`. Order matters, so follow these steps before the maintenance window.

1. If the stack uses extra Compose files, name all of them in `COMPOSE_FILE`. Include `docker-compose.yml` itself and any `docker-compose.override.yml`:

   ```bash
   export COMPOSE_FILE=docker-compose.yml:docker-compose.egress.yml
   ```

2. Place the new archive in a directory that will stay, because the upgraded stack runs from it.

3. Run `umask 022` if your umask is stricter than `022`. Without this, the new stack doesn't start.

4. Leave the old stack running and change to its Compose directory, the one that contains its `docker-compose.yml`.

5. Extract the archive, record the names and copy the settings. `<directory>` is the full path from step 2, and `<archive>` is the archive's file name without `.tar.gz`:

   ```bash
   releases="<directory>"
   tar -xzf "$releases/<archive>.tar.gz" -C "$releases" &&
   sh "$releases/<archive>/compose/keep-names.sh" && cp .env compose.config.yaml "$releases/<archive>/compose/"
   ```

   The script runs ahead of `cp`, so the copied `.env` already contains the names. If any command fails, resolve the error before you edit the new files.

6. Check whether the "Customized deployments" steps of Anthropic's upgrade procedure apply. On Docker Compose they apply to stacks that use agent identity or a separate database role for migrations. The separate role triggers them on Kubernetes as well, where the egress gateway, a custom sandbox image and the Files API are the other triggers.